The tear-sheet skill of the partner-built S&P Global plugin, in the anthropics/financial-services GitHub repository, sets three consistency checks beyond margins and growth. Revenue shown by segment must sum to total revenue within rounding tolerance; if it doesn't, Claude omits the total row rather than publishing inconsistent math. Any "% of Total" column must sum to about 100%. Where both EV (enterprise value) and EV/Revenue appear, EV / Revenue must approximately equal the stated multiple. All three are enforced during the skill's calculation pass.